Two administrators at a media group compare results for the same subsidiary. One uses a key limited to the subsidiary, and the other uses the parent company's key with a filter for that subsidiary. The first list contains sign-in entries that the second does not.

The cause is how `GET /v1/compliance/activities` in the Claude Compliance API handles copies. Some sign-in, failed sign-in and sign-out activities, and some changes to the parent's security settings, apply to several organizations, and the feed records a copy for each one. A key restricted to one organization returns that organization's copies. A key for the parent organization never returns copies, even when the request filters by `organization_ids[]`. Anyone who wants the subsidiary's copies has to call the endpoint with a key restricted to that subsidiary.